To save a few lines, the author of a pet-adoption matching service created one tracking object and handed it to both of the service's Claude clients. The client that writes pet profiles lists four backup models, and the client that answers adopters lists one. Now the second client reports that the state's index is out of bounds.

Both clients run client-side fallback, the beta SDK middleware that retries refused requests on a list of fallback models. The tracking object is its state, which records which model answered. This error means that the state was shared with a middleware that has a longer list, here the four-model one.

The author should use a separate state for each client. Within a single conversation the same state object still has to accompany each request, since without it every turn goes to the first model again.